**Welcome note for a new Safety Case reviewer**

Your first week will involve the storage bucket attached to our Enterprise Frontier Safeguards (EFS) workspace. EFS is in beta. The bucket sits in our own cloud account, and Anthropic writes three categories of data to it. You will be able to open only two of them.

*Sealed Safety Data* is the category you can't read. It holds prompts, responses, and model reasoning, encrypted in Anthropic's format, and its purpose is automated safety monitoring. Owning the storage doesn't change this, so nobody on our team can show you what is inside.

*Transcripts* are where you read what was asked and answered. Anthropic writes them in a form our team can read, and Anthropic's identities can't read them in our bucket.

*Safety Correspondence* is the collective name for Safety Cases, Safety Notices, and our Safety Case Responses. Both our team and Anthropic can read this category.

When you open your first Safety Case, don't look for the conversation in it. A case carries identifiers and details such as its status, timestamps, policy categories, and any enforcement action taken, plus references to the related Transcripts. Prompts and responses never appear in a case, a notice, or a response that we write. To see the exchange behind a case, follow its references to the Transcripts.

One point explains why we plan bucket access deliberately. Transcripts might include requests that never lead to a Safety Case, so a person who can read the bucket may see readable prompts and responses beyond those tied to cases.